**Polling with `client.messages.batches.retrieve` in Python**

`client.messages.batches.retrieve` in the Anthropic Python SDK fetches a Message Batch by its ID. Placed inside a `while True` loop, it becomes a polling routine for the Claude Message Batches API. Each pass reads the batch's `processing_status` field, leaves the loop when the value is `"ended"`, and otherwise sleeps for 60 seconds before the next check.

```python
import time
import anthropic

client = anthropic.Anthropic()

MESSAGE_BATCH_ID = "msgbatch_01HkcTjaV5uDC8jWR4ZsDV8d"

message_batch = None
while True:
    message_batch = client.messages.batches.retrieve(MESSAGE_BATCH_ID)
    if message_batch.processing_status == "ended":
        break

    print(f"Batch {MESSAGE_BATCH_ID} is still processing...")
    time.sleep(60)
print(message_batch)
```